`--aws-sigv4` is the curl option that signs Anthropic's example List Memory Versions request on Amazon Bedrock with AWS Signature Version 4 (SigV4). List Memory Versions is the beta Claude API endpoint for reading a memory store's version history. The option works together with `--user`, which supplies the AWS credentials:

```bash
--aws-sigv4 "aws:amz:$AWS_REGION:bedrock" \
--user "$AWS_ACCESS_KEY_ID:$AWS_SECRET_ACCESS_KEY"
```

The signing string contains the AWS region and ends in `bedrock`. The `--user` value is the access key ID and the secret access key, joined by a colon.